After every exchange, a tabletop campaign-writing tool zips up the agent's working folder and saves the chat, then restores both when the author returns. The developer is tired of maintaining that shuffle.

Sessions in Claude Managed Agents (beta) are stateful. A session is a running agent instance, and its filesystem and conversation history persist across multiple interactions. The maps and notes the agent wrote earlier are still there for the author's next message, so the zip-and-restore code isn't needed.

Statefulness has a data-retention consequence. Transcripts persist until you delete them, and sessions can be deleted at any time through the API. Managed Agents is not eligible for Zero Data Retention (ZDR). The one exception is self-hosted Managed Agents, the whole service on your own infrastructure, under Legacy ZDR.